**Q: What exactly do I type to identify a person in the Claude Code iMessage plugin? Their contact name, their number, something else?**

You use their handle address, which is how iMessage identifies senders. It is either a phone number in `+country` format or the person's Apple ID email, and its form matches what appears at the top of the conversation in Messages.app. A number keeps its `+` and has no spaces or dashes, as in `+15551234567`. An email looks like `someone@icloud.com`.

When the exact form is unclear, check the output of the `chat_messages` tool. Under the `pairing` policy, where unknown senders get a pairing code, you can also read it from the pending entry in `access.json`.